Seeing where each surface protein is expressed across cells calls for a row of UMAP panels, one per protein. For CITE-seq data modeled with totalVI, the scvi-tools skill in Anthropic's Bio-Research plugin draws five such panels in its totalVI reference, for CD3, CD4, CD8, CD19 and CD14. Each panel takes its colors from one column of the denoised protein matrix, located by the protein's position in `adata.uns["protein_names"]`, and is drawn on its subplot `ax` by `sc.pl.umap`.

```python
idx = adata.uns["protein_names"].index(protein)
sc.pl.umap(
    adata,
    color=adata.obsm["protein_denoised"][:, idx],
    ax=ax,
    title=protein,
    show=False
)
```